**`vaults.credentials.create` with an OAuth `auth` hash (Claude Managed Agents, Ruby SDK)**

`client.beta.vaults.credentials.create` stores an MCP server's OAuth credential in a Claude Managed Agents vault. It receives the vault's ID, a `display_name:` for the credential and an `auth:` hash. For OAuth, that hash has `type: "mcp_oauth"` together with `mcp_server_url`, `access_token`, `expires_at` and a nested `refresh` hash. This Ruby call saves a Slack credential.

```ruby
credential = client.beta.vaults.credentials.create(
  vault.id,
  display_name: "Alice's Slack",
  auth: {
    type: "mcp_oauth",
    mcp_server_url: "https://mcp.slack.com/mcp",
    access_token: "xoxp-...",
    expires_at: "2026-04-15T00:00:00Z",
    refresh: {
      token_endpoint: "https://slack.com/api/oauth.v2.access",
      client_id: "1234567890.0987654321",
      scope: "channels:read chat:write",
      refresh_token: "xoxe-1-...",
      token_endpoint_auth: {type: "client_secret_post", client_secret: "abc123..."}
    }
  }
)
```